After moving from Claude Opus 4.6 to Claude Opus 4.8, a theater-lighting company sees its per-request estimate drift. The agent edits cue-list files, and nobody touched the tool version, so the developer assumed the fixed overhead would stay put.

The text editor tool's overhead depends on the model generation. `text_editor_20250728` needs 745 additional input tokens on Claude 4.6 and earlier models. On Claude 4.7 and later models, and on Claude Mythos Preview, the same version needs 974. The move therefore adds 229 tokens for this tool.

Nothing else about the tool's pricing is special. It uses the same structure as other tools, at the standard input and output token rates of the chosen model. The tool use system prompt also varies by model: 497 tokens on Opus 4.6 and 290 on Opus 4.8 when tool choice is auto or none.